Eight failed tries without a quick success is the point at which Claude Code gives up on one step in a very large git repository, and it does not attempt that step there again during the session. This came with Claude Code 2.1.333 on November 30, 2026, as part of improving the time Bash commands spend waiting for the Bash edit diff.